To implement Zoom Meeting SDK interfaces on Windows correctly, a developer may rename an override's parameters but must keep their types and order identical to the interface's. The set of required methods depends on the SDK version. Methods wrapped in `#if defined(WIN32)` are still mandatory, and no pure virtual method (one marked `= 0`) may be skipped. These are the four critical rules in the "Virtual Method Implementation Guide" of the partner-built Zoom plugin in Anthropic's knowledge-work-plugins repository.